A backend engineer named Tomás upgrades Claude Code because the newer version adds a capability his team has been waiting for. He launches it, looks for the addition and finds nothing, so he starts wondering whether the upgrade applied.

The gap can occur even when the upgrade worked. Some Claude Code features are flag-gated: they're switched on by feature flags that Claude Code fetches from Anthropic. After an upgrade to a version that adds one of these features, it can be absent from the first session on that version.

When Claude Code fetches the flags during that session, it stores them on the machine. Tomás therefore quits and starts `claude` once more on the same computer. If the feature still doesn't appear, he checks whether his setup skips the fetch, as `CLAUDE_CODE_DISABLE_FEATURE_FLAGS` or `CLAUDE_CODE_DISABLE_NONESSENTIAL_TRAFFIC` can cause.